An estimated gain, in Claude API latency work, is a judgment about a change that has not been timed. It is expressed on a three-step scale of largest, medium or small, and never as a number of seconds. Only actual timing can justify a figure in seconds. Keeping the two forms distinct stops an estimate from being mistaken for a measurement.